`mcpServers` is the top-level object of an MCP Inspector catalog file (the Inspector's own writable server list) or config file (a read-only list passed with `--config`). It follows the familiar MCP client config shape, one named entry per server, and Inspector-specific settings such as `protocolEra` sit alongside the usual fields in each entry. The example holds one stdio server and one HTTP server.

```json
{
  "mcpServers": {
    "my-stdio-server": {
      "command": "node",
      "args": ["build/index.js"],
      "env": { "API_KEY": "..." }
    },
    "my-modern-server": {
      "type": "http",
      "url": "https://api.example.com/mcp",
      "protocolEra": "modern",
      "modernLogLevel": "info",
      "headers": { "X-Tenant": "acme" },
      "roots": [{ "uri": "file:///Users/me/project", "name": "project" }]
    }
  }
}
```